**Decision Guide: Reuse, Write or Expand?**

While assembling an initiation report, Claude has to decide how to treat each part. The Task 5 (Report Assembly) reference of the initiating-coverage skill, in the equity-research plugin of Anthropic's anthropics/financial-services repository, settles the common cases.

**Does the text already exist in the Task 1 company research?** Reuse it. Those 6-8K words go in almost verbatim, changed only by reformatting and added charts. Rewriting them is listed as a pitfall.

**Is the part quantitative?** Writing effort belongs here, on projections, scenarios and valuation. Projection Assumptions must run 2,000-3,000 words with product-by-product and region-by-region detail. Scenario Analysis takes 1,500-2,000 words and needs specific parameters for the Bull, Base and Bear cases.

**Does it cover management?** Provide bios of 300-400 words each for 3-4 key executives.

**Is the length making a placeholder tempting?** Do not use one. The reference names shortcuts due to length as the most common mistake and says many reports fail through phrases like "details would be included here" or "see model for data". The instruction is to write each section in full, extract each table, embed each chart and spend whatever tokens that requires.

**Is a new passage ready?** Test it against seven standards. The most important information should come first, and numbers and metrics should lead. Concrete examples should replace generic statements. Facts should be presented objectively with risks acknowledged, and views stated clearly with supporting evidence. The voice should be active, as in "We estimate revenue will reach $500M", and the words "might", "could" and "possibly" should be absent.